**Planning brief: retiring a long-lived project**

A team wants to retire a claude.ai project that has been in heavy use. It is in the new projects experience, and the administrator of the Claude Enterprise organization will call Delete project in the Compliance API with a Compliance Access Key holding `delete:compliance_user_data`. Four questions shape the plan.

**How many sessions does it have?** Above 5,000 sessions, the call can be refused with 409 Conflict. If that happens, the call deletes nothing, and the schedule should allow for the possibility.

**Is a thread connected to the owner's computer?** The session of such a thread is one example of a session that blocks the delete. The result is again a 409 with the project's content untouched by that call. Other sessions can block the delete too, so the absence of such a thread does not guarantee success.

**Who owns its scheduled tasks?** Record the owners now. The delete ends some of the project's tasks, while others can keep running after the project is gone. The user who owns a surviving task can delete it in claude.ai.

**Which chats and sessions will people look for afterward?** The call deletes the project with its remote sessions and stops any session that is running, but some remote sessions can be left in place. Some chats can be left as well, and the response does not identify the chats it affected. To export the owner's chats beforehand, call List chats with the owner's ID in `user_ids[]` and no `project_ids[]`. A chat that stays and is no longer wanted can be removed with Delete chat.